**The advice I got from `claude-opus-4-8` was short, well under my 1024-token limit, yet the result says it hit the cap. How?**

The visible advice is only part of what gets counted. On the advisor tool (beta, Messages API), `max_tokens` in the tool definition limits the advisor model's total output per call, meaning its thinking plus its advice text. The executor model receives just the advice text and never the advisor's thinking, so tokens spent on thinking use up the cap without appearing in the result.

You can confirm a cutoff from the result's `stop_reason`. It typically reads `"end_turn"`, and it reads `"max_tokens"` when the cap was reached. Since 1024 is the lowest value allowed, raise the number to leave room for both thinking and text.